Access Transparency has no customer-facing off switch. The feature, which gives eligible organizations an audit record through the Compliance API of human access to their data by Anthropic personnel, cannot be turned off in the Claude Console. It cannot be turned off through the API either. While it is enabled, each human view of retained covered content by an Anthropic employee writes an `anthropic_access` activity to the Activity Feed.